To keep track of who wrote what, a curriculum designer tags every training example with a `reviewer` name and a `topic` label. Only some of his examples carry a system message, and he wonders whether he must invent one for the rest before finetuning Claude on Amazon Bedrock.

Two dataset rules from the Claude Cookbook's August 2024 tutorial on finetuning Claude 3 Haiku settle this. The `system` field is optional, so examples without one can stay as they are. Extraneous keys are not allowed, so `reviewer` and `topic` have to be removed from each line of the JSONL file (one JSON object per line). A line without a system message looks like this:

```json
{"messages": [{"role": "user", "content": "What is a fraction?"}, {"role": "assistant", "content": "A fraction is a part of a whole."}]}
```